**Memory, bash, text editor, computer use, browser use: trained schemas, client execution**

The memory, bash, text editor, computer use, and browser use tools share two traits in the Claude API. Anthropic publishes their schemas and trains Claude on them. They are also client tools, which means Anthropic does not execute them. When Claude emits a `tool_use` block (its structured request to run a tool) for any of the five, your application performs the operation and replies with a `tool_result`.